Two services at a film-festival scheduling startup declare Claude's web search tool with nothing but a type and a name. An engineer writing the team wiki assumes that both invoke search the same way, since neither says anything about it.

They don't, if the versions differ. On the Claude API, the `allowed_callers` field controls how a tool can be called: directly by Claude (`"direct"`), from inside a code execution container (for example `"code_execution_20260120"`), or both. When the field is omitted, the version decides. Earlier versions such as `web_search_20250305` default to `["direct"]`, while the `_20260209` versions of the web tools default to the code execution caller only.

```json
[
  { "type": "web_search_20250305", "name": "web_search" },
  { "type": "web_search_20260209", "name": "web_search" }
]
```

Comparing the two services' definitions above, the first allows direct calls and the second allows only calls from code execution.